**The `include_archived` query parameter**

`include_archived` controls whether archived memory stores show up in the results of List Memory Stores (Amazon Bedrock), a beta endpoint of the Claude API. It is an optional boolean that defaults to false, so an ordinary request leaves archived stores out. Setting it to true adds the archived stores to the list.

```
GET /anthropic/v1/memory_stores?include_archived=true
```